**Q: Porting our org-management scripts to Claude Models on Google Cloud (Anthropic managed). Do I carry the Admin API key over?**

No, an Admin API key isn't the credential there. On Claude Models on Google Cloud (Anthropic managed), use that platform's own credentials instead. Claude Platform on AWS follows the same rule.

Admin API keys belong to the two places where you manage an organization directly with Anthropic. A Claude Console organization (`platform.claude.com`) uses a Console Admin API key or a token with the `org:admin` scope, and a Claude Enterprise organization (`claude.ai`) uses an Enterprise Admin API key. While porting, also check which Admin API endpoints you can call on your cloud platform before assuming every script carries over unchanged.